Dana's setup script works in her terminal, yet under her Claude Code plugin tests it behaves as if a variable she exported were empty and her home folder were somewhere else.

That is how `claude plugin eval` (Claude Code v2.1.269 or later) runs a scaffold script, the Bash file named in `context.scaffold_script` that prepares a case's workspace when `--scaffold` is passed. The script starts in the empty workspace with a small fixed environment:

* `PATH` from her shell
* `HOME`, set to the run's temporary home directory
* `TMPDIR`
* a few constants such as `TERM=dumb`

Nothing else from Dana's shell reaches the script. Moving the value into one of the case's `EVAL_*` variables doesn't help, because those don't reach it either. She rewrites the script so that it depends only on that fixed environment.